**Listing output style names after a reload**

A TypeScript Agent SDK application that reloads output styles gets back the names of the styles now on offer, custom ones alongside the built-in ones. The entries are plain strings, collected in one property:

```typescript
{ available_output_styles: string[] }
```

This object is returned by the `reloadOutputStyles()` method, and the SDK calls its type `SDKControlReloadOutputStylesResponse`.